**How recent is Claude Haiku 5.5's knowledge?**

*It came out in October 2026, so I assume it knows things up to then, same as the other current models?*

The release date and the cutoff are different. Claude Haiku 5.5 was released on October 7, 2026, but its training data cutoff is June 2026, and so is its reliable knowledge cutoff. The reliable knowledge cutoff is the date through which a model's knowledge is most extensive and dependable.

The lineup is not uniform either. Claude Fable 5.2 matches Claude Haiku 5.5 with a reliable knowledge cutoff of June 2026. Claude Opus 5.6 and Claude Sonnet 5.6 extend later, with a reliable knowledge cutoff of October 2026.